Two tickets need writing at a seed-catalog company that is connecting its private germination-data server to claude.ai: one for the person who deploys containers, and one for the network administrator. The project lead wants to put the right items on each.

The project uses a Claude Enterprise MCP tunnel, which adds a private Model Context Protocol (MCP) server as a custom connector. The tunnel stack is a few containers from Anthropic's published images, and its settings divide into two groups.

- **Configuration** covers proxy settings and chart values. The stack's proxy, `mcp-proxy`, matches each request's hostname to a route, and Helm is the deployment method on Kubernetes. This belongs on the deployer's ticket.
- **Network requirements** cover hostnames, ports, and forward proxy settings. The stack needs outbound connections and can reach Anthropic through an HTTP forward proxy. This belongs on the administrator's ticket.